**When the problem is your organization's payment route**

Checking the customer's account won't explain every refusal to bill them. If your organization doesn't pay Anthropic directly, Anthropic has no way to charge customers on your behalf through Claude Platform linked billing (beta). Move customer billing to an organization that Anthropic does bill directly. The Claude API reports this condition as a `403 permission_error` that lacks an error code.